**Keeping Foundry inference in the United States**

Inference that stays within the United States is available on Microsoft Foundry through the US Data Zone Standard deployment type, which requires the Hosted on Azure option. The alternative type, Global Standard, lets inference run in any available region. It is offered on Azure hosting and is the only type for deployments hosted on Anthropic. These selections, made at model deployment, determine residency for Claude Desktop on third-party (3P), the mode that uses a provider you configure. History is a separate matter: it sits on the user's device, and SSH remote sessions store it on the remote host.